`ENABLE_CUSTOMIZED_UI_FLAG` is the option that puts the Zoom Meeting SDK for Windows into Custom UI mode, in which an app creates its own window for the meeting video. It is assigned to `obConfigOpts.optionalFeatures` on the `InitParam` before `InitSDK` is called. The Custom UI example in the Zoom plugin from Anthropic's knowledge-work-plugins repository marks the assignment as critical:

```cpp
// CRITICAL: This is what makes it Custom UI mode
initParam.obConfigOpts.optionalFeatures = ENABLE_CUSTOMIZED_UI_FLAG;

SDKError err = InitSDK(initParam);
```